**Am I right that the audience skill in Business Context Skills - Automations.app defines segments without building profiles of individual people?**

That matches how the plugin's Claude marketplace listing describes it. The skill is named `business-context-audience-segments`, and it drafts two things for use in analysis: business audience definitions and segment inclusion rules, meaning the rules that decide what belongs in a segment.

The listing attaches two limits to that work. The skill does its drafting "without profiling individuals or exposing personal information." Its output therefore concerns audiences and the rules for segments, and it is described as a draft. The skill is one of 12 in the Business Context Skills - Automations.app plugin.